**How do we find out when Anthropic drops a Safety Case into our EFS bucket?**

*We serve Claude to our customers from Google Cloud with Enterprise Frontier Safeguards. Nobody wants to refresh a bucket listing all day.*

Attach Pub/Sub notifications to every bucket you use for Enterprise Frontier Safeguards (EFS, in beta). Enable Pub/Sub in the bucket's project, then create two notifications on the same topic, one per prefix, so neither a Safety Case nor a Safety Notice slips past:

```bash
gcloud services enable pubsub.googleapis.com --project=BUCKET_PROJECT_ID

gcloud storage buckets notifications create gs://YOUR_BUCKET \
  --topic=efs-cases --event-types=OBJECT_FINALIZE \
  --object-prefix=review-cases/ --project=BUCKET_PROJECT_ID

gcloud storage buckets notifications create gs://YOUR_BUCKET \
  --topic=efs-cases --event-types=OBJECT_FINALIZE \
  --object-prefix=review-notices/ --project=BUCKET_PROJECT_ID
```

A platform with buckets in several regions repeats both notification commands for each bucket.